**How do I submit my skill so the whole organization can get it?**

*I'm new to this. I saved my analysis pipeline as a skill in Claude, and our Owner said I need to "publish" it before she can give it to everyone. Where is that?*

Open your skill and select **Publish to org**. The same step works for a plugin. This is available on Claude Team and Enterprise plans, and your Owner should first confirm that **Publishing** is set to **Open** or **Requires review** in **Organization settings > Policy**. If review is required, your request goes to **Organization settings > Requests**, where an Owner approves it. Edits you make afterward reach everyone only when you publish again.